**Held messages delivered after a mode switch**

Messages from your other Claude Code sessions that were waiting for approval can reach Claude without your pressing **Approve**. For example, a session that bypasses permission prompts holds a message from a prompting sender. If it then moves to a prompting mode, Claude Code runs the inbound rules again, hands over what they now allow, and displays a notice. The trigger is a change in the receiving session's permission-mode class, between bypassing and prompting.